Gareth typed `/steward` so Claude Code would follow his pull request, and got `entry 2 of 9 on your PATH is empty (a stray colon)`. Any message about an entry `on your PATH` means that entry blocks the watch, Claude's ongoing work on the pull request.

He can take the entry out of `PATH` or write it as a full path. The edit belongs in his shell's profile, or in Windows environment variables, and also in any `env` block of his Claude Code settings that sets `PATH`.

On native Windows there is one more step: remove the line that adds the entry, such as `./node_modules/.bin`, from any hook, `~/.bashrc`, or `~/.bash_profile`.

Gareth then quits Claude Code, starts it again from a new terminal, and types `/steward`.